Before adding a bank integration to Claude, the operations lead at a software startup wants an exact inventory of what it lets Claude call. His company is a Grasshopper Bank customer, and he prefers names to general descriptions.

The Grasshopper Bank connector, an MCP server that connects Claude to a customer's banking data, has a "Tools" list on its Claude marketplace page. Six tools appear there:

```
accounts_list
documents_list
external_accounts_list
products_list
scheduled_transfers_list
transactions_list
```

Each of the six names ends in `_list`, and the first parts of the names refer to accounts, documents, external accounts, products, scheduled transfers and transactions. He can copy these six names into his notes as the set of tools that the Grasshopper Bank listing shows.